A PR Steward session, in which Claude works on a pull request, can push to any branch in the repository that GitHub lets the Claude GitHub App push to. Its reach is therefore wider than the pull request's own branch. Before listing a bot for PR Steward, add branch rules to the default branch and your release branches. Keep the Claude GitHub App off the bypass lists of those rules, and keep the git identity of any self-hosted environment's runner off them as well.